**Stopping deliveries to an organization webhook, and what is lost**

Deliveries to an organization-owned webhook endpoint in the Claude API can be stopped with an update call, but the stop has a cost. Any event that occurs during the stop will never reach the endpoint. The setting is the `state` body parameter with the value `"disabled"` in Update Organization Webhook Endpoint, and `"enabled"` reverses it for later events. The operation is a beta that requires `anthropic-beta: webhooks-2026-10-07` and Anthropic's activation of the organization. It cannot be used where HIPAA readiness is enabled.